Consider a company reselling Claude access through Amazon Bedrock that signs up a customer who has no plan to use Enterprise Frontier Safeguards (EFS). Any of that customer's requests that are retained will be kept and reviewed by Amazon. The company can skip creating a Bedrock project, which is what isolates end customers who do use EFS. What it does create for the customer is a user profile, made without the attestation.